Two developers at an architecture firm disagree about who last edited a token-exchange rule, and whether it was a person or a service account.

Items in the `anthropic_federation_rules` data source of the Anthropic Terraform provider (public beta) record when and by whom. `created_at` and `updated_at` give when a federation rule was created and last updated, and `archived_at` is set if it is archived. Alongside them, `created_by_actor_id`, `updated_by_actor_id` and `archived_by_actor_id` hold the tagged ID, prefixed `user_` or `svac_`, of the actor that created, last updated or archived the rule.

```hcl
data "anthropic_federation_rules" "all" {}

output "last_edit" {
  value = { for r in data.anthropic_federation_rules.all.items : r.id => {
    at = r.updated_at
    by = r.updated_by_actor_id
  } }
}
```

The `by` value names the last editor, and its prefix shows the kind of ID.